`phone:write:batch_emergency_locations` is the granular OAuth scope for the Zoom Phone endpoint "Batch add emergency service locations". It comes in an `:admin` and a `:master` form. The Zoom plugin's scopes reference in anthropics/knowledge-work-plugins lists it separately from `phone:write:emergency_location`, which is the scope for "Add an emergency service location", the endpoint that adds a single location.

```
phone:write:batch_emergency_locations:admin
phone:write:batch_emergency_locations:master
```